**When older laptops run the script with nothing passed in**

Kwame added an argument to the auth script that his nonprofit uses with Claude Desktop on 3P (third-party). On a few laptops that had missed updates, the script fell back to its default and printed the wrong team's key.

The argument was set in `headersHelperArgs`, the `managedMcpServers` field that passes arguments to the `headersHelper` script, which prints auth headers as JSON. A version of the app that does not know `headersHelperArgs` passes no arguments at all. For that reason, the script should fail when a needed argument is missing. Kwame removes the fallback:

```sh
#!/bin/sh
case "$1" in
  research|outreach) ;;
  *) echo "team argument missing" >&2; exit 1 ;;
esac
printf '{"x-api-key":"%s"}' "$(cat "/opt/ngo/keys/$1")"
```

With `"headersHelperArgs": ["research"]` in the entry, updated laptops get the research key, and the script exits with an error on outdated ones.